A shared `threading.Event` can make the background work of a Python async tool loop stoppable. In Anthropic's async tool loop tutorial for the Claude Messages API, the event is named `stop`, and the stand-in slow tool `run_tests` waits on it for up to 10 seconds. If the event is set, the function raises an error in place of returning its fixed summary.

```python
import threading

stop = threading.Event()


def run_tests(package: str) -> str:
    if stop.wait(timeout=10):
        raise RuntimeError("The test run was stopped.")
    return f"{package}: 227 passed, 1 failed (test_login)"
```